One response can describe more than one attempt at a Claude request. Suppose a first model declines and a second model then handles the request: the declined attempt and the retry are each reported in the same response. They remain distinct for billing, with the retry added to any charge for the refusal. This reporting behavior belongs to server-side fallback on Claude Platform.